**The token endpoint response in MCP authorization**

In Model Context Protocol (MCP) authorization, which follows OAuth 2.1 for HTTP-based transports, the authorization server's `token_endpoint` answers a successful code exchange with JSON like this:

```json
{
  "access_token": "eyJhbGciOiJSUzI1NiIs...",
  "token_type": "Bearer",
  "expires_in": 3600,
  "scope": "mcp:tools"
}
```

The value of `access_token` is the credential that the MCP client presents to the MCP server. It goes in an `Authorization: Bearer <token>` header on every HTTP request, not only the first one, and it never goes in the URL.